Spara, in its Claude Marketplace plugin listing, names five jobs that its AI agents perform when they talk to buyers. The agents engage and qualify every website visitor, run interactive AI product demos, reactivate dormant leads, follow up after events, and handle customer onboarding. This list is Spara's own description of what the agents do for go-to-market teams.